**Did `launchctl setenv NODE_EXTRA_CA_CERTS ...` on my Mac, restarted Claude Desktop, same cert errors. What am I missing?**

A `NODE_EXTRA_CA_CERTS` value set with `launchctl setenv` has no effect on Claude Desktop. For Claude Desktop on 3P (third-party inference), version 4.16336.0 or later, set it in the `env` block of Claude Code managed settings, such as `/Library/Application Support/ClaudeCode/managed-settings.json`:

```json
{
  "env": {
    "NODE_EXTRA_CA_CERTS": "/Library/Application Support/ClaudeCode/corp-ca.pem"
  },
  "parentSettingsBehavior": "merge"
}
```

A device's first managed settings need `parentSettingsBehavior`, or they can replace Claude Desktop's policy, including the sandbox. In existing settings, leave that key unchanged. After you quit and reopen the app, the agent (the Claude Code engine that runs sessions) trusts the CAs in that file in the Claude tab and in local Code sessions.